Repeating the same base address and headers on every weather request was making Leila's Kotlin code messy. She builds tools for a farming cooperative and wants one shared setup for all calls to the National Weather Service API.

The Kotlin Model Context Protocol (MCP) weather server tutorial configures a single Ktor client:

```kotlin
val httpClient = HttpClient(CIO) {
    defaultRequest {
        url("https://api.weather.gov")
        headers {
            append("Accept", "application/geo+json")
            append("User-Agent", "WeatherApiClient/1.0")
        }
        contentType(ContentType.Application.Json)
    }
    install(ContentNegotiation) {
        json(Json { ignoreUnknownKeys = true })
    }
}
```

The `defaultRequest` block sets the URL, the `Accept` and `User-Agent` headers, and the JSON content type. `ContentNegotiation` is installed with `ignoreUnknownKeys = true`. The tutorial's build file provides Ktor 3.2.3 through `ktor-client-cio`, `ktor-client-content-negotiation` and `ktor-serialization-kotlinx-json`. Leila's helpers can then request paths such as `/alerts/active/area/NY` on this client.